**Q: We're an AWS shop, so I assumed `pip install "anthropic[aws]"` is what I need to use Claude through Amazon Bedrock. Right?**

No, that extra is for a different integration. The Anthropic Python SDK has two AWS integrations, and each one has its own pip extra (the optional name in square brackets):

```bash
# Amazon Bedrock
pip install "anthropic[bedrock]"

# Claude Platform on AWS
pip install "anthropic[aws]"
```

Since you are going through Amazon Bedrock, install `anthropic[bedrock]`. The `aws` extra adds support for Claude Platform on AWS. Choose by the name of the platform you use, because being on AWS doesn't tell you which of the two applies.